A model's data retention requirements stay in effect when a request uses Resumable Messages. This Messages API beta, offered on select models, lets Claude pause a long turn and finish it in a later request with a resumption token. The feature is eligible for zero data retention (ZDR), but that eligibility belongs to the feature and doesn't override what the chosen model requires. It doesn't reach message threads or Message Batches either, which aren't eligible for ZDR.